A coding tutor app lets students watch an agent work through their exercise. The Go backend should show what the agent says as plain text and add a small note such as "[Using tool: ...]" whenever it turns to a tool.

Claude Managed Agents delivers these as two event types on the session's event stream. In the Go SDK's beta API, `anthropic.BetaManagedAgentsAgentMessageEvent` holds the agent's words in `event.Content`, a list of blocks, each read through `block.Text`. `anthropic.BetaManagedAgentsAgentToolUseEvent` names the tool in `event.Name`.

```go
for stream.Next() {
    switch event := stream.Current().AsAny().(type) {
    case anthropic.BetaManagedAgentsAgentMessageEvent:
        for _, block := range event.Content {
            fmt.Print(block.Text)
        }
    case anthropic.BetaManagedAgentsAgentToolUseEvent:
        fmt.Printf("\n[Using tool: %s]\n", event.Name)
    }
}
```

The `stream` variable is opened with `client.Beta.Sessions.Events.StreamEvents`, and `AsAny()` turns each item into its concrete event type. The inner loop visits every block of the message so that all of its text is printed.